**Server-managed settings and network interception**

Server-managed settings travel over the network from `api.anthropic.com` to each Claude Code client in a Claude for Teams or Claude for Enterprise organization. If that traffic is intercepted or redirected, or if TLS validation is disabled, the settings the client receives can be altered. This is one of the reasons the feature counts as a client-side control and not a security boundary.